Kenji, a QA tester on a Max plan, wants Claude to click through a native app on his Mac and is about to type the request in Claude Desktop's Code tab. Some setup comes first.

Screen control is the job of computer use, and it has to be on before he asks. In the desktop app he opens **Settings > Capabilities** and turns on the **Enable computer use** toggle under **Computer use**.

Because he is on macOS (version 14 or later is required), he also grants two system permissions: **Accessibility**, which lets Claude click, type, and scroll, and **Screen Recording**, which lets Claude see what's on screen. The toggle takes effect only after both are granted. A Windows user is finished after the toggle. Computer use runs on the actual desktop with access to whatever Kenji approves.